Why does the same signing key show up as two different base64 strings? A developer at a sailing charter marketplace compares them, finds they don't match, and suspects a corrupted download.

Nothing is corrupted. Every `log_keys` entry from `GET /v1/compliance/transparency_log/keys`, in the beta Access Transparency transparency log, presents one key in two forms. `public_key` is the base64 DER `SubjectPublicKeyInfo`. `verifier_key` is a C2SP note-verifier string shaped `<origin>+<key_hash>+<base64 key>`, and its base64 part decodes to a type identifier followed by the DER-encoded key:

| `algorithm` | Type identifier |
| --- | --- |
| `ecdsa_p256_sha256` | the byte `0x02` |
| `ml_dsa_65` | the byte `0xff`, then the text `axt.anthropic.com/ml-dsa-65` |

That prefix explains the mismatch. Code that expects plain DER takes `public_key`. Code that starts from `verifier_key` removes the identifier to reach the DER bytes, after skipping any key whose algorithm it does not support.